# Where credentials sit while an mcpdo connection is open

Credentials used by an open mcpdo connection in MCP Inspector v2 live in process memory as well as in the secret store. For a stdio server, the resolved configuration includes `env:` values fetched from that store. For an HTTP connection, the OAuth tokens in use are held, and they are read again from the store to re-dial a transport that dropped. The same process owns each live MCP connection and is the parent of every stdio server's child process. It is the background daemon `mcpdod`.